# Troubleshooting List Compliance Group Members requests

These entries cover common points of confusion with the Claude API endpoint that lists a group's members.

**Only 500 members came back, but the group is bigger.**
The `limit` query parameter is optional and defaults to 500, so a request without it returns at most that many results. Raise it as far as 1000 if you want larger batches. The rest of the list has to be fetched as further pages.

**Setting `limit=5000` or `limit=0` seemed like a shortcut.**
Neither value falls in the accepted range, which runs from a minimum of 1 to a maximum of 1000.

**The group's display name is in the URL.**
The `group_id` path parameter expects the group's tagged ID, a string that looks like `rbac_group_abc123`. Put that ID in the path segment between `groups/` and `/members`.

**The code loops over the response as if it were an array.**
The body is an object. Members sit in its `data` array, next to two sibling fields: the boolean `has_more` and `next_page`, which is a string or null.

```json
{ "data": [], "has_more": false, "next_page": null }
```

The snippet above illustrates the shape only; `data` normally holds member objects.

**It is unclear which headers belong on the request.**
Two headers are listed for this endpoint. `anthropic-version` is a string, and `2026-10-21` is the value in Anthropic's example request. `x-api-key` is also a string, and of the two it is the one marked optional.